Amara leads a data team and wants an agent to help when nightly jobs fail. A colleague proposes pasting a popular "data engineering best practices" article into an LLM and asking it for agent instructions. Meanwhile, the team's shared drive holds years of incident reports and runbooks.

What Amara wants is an Agent Skill, instructions in a `SKILL.md` file that an agent loads when the skill activates. A skill can be synthesized by feeding a body of existing knowledge into an LLM, and that material should be project-specific. A data-pipeline skill built from the team's actual incident reports and runbooks will outperform one built from the generic article, because it captures their own schemas, failure modes and recovery procedures. She should give the LLM the incident reports and runbooks, skip the article, and ask it to synthesize the skill.